Claude was shown a reduced copy of a wide wiring diagram and names a rectangle on it. The electrician-turned-programmer who holds the full-size file now needs the matching rectangle there, and he is unsure whether width and height need separate conversions.

One factor is enough. In the Claude Cookbook's Python zoom tool, the copy shown to Claude is resized with its aspect ratio preserved, so `handle_zoom()` computes a single scale from the width of the full-resolution `original` and the viewed width `view_w`. It multiplies and rounds each coordinate, crops the original, and enlarges the crop with LANCZOS resampling:

```python
scale = original.width / view_w
box = (round(x1 * scale), round(y1 * scale), round(x2 * scale), round(y2 * scale))
cropped = original.crop(box)
zoomed = cropped.resize(zoom_size(cropped.width, cropped.height), PILImage.Resampling.LANCZOS)
```

`PILImage` is Pillow's `Image` module, and `zoom_size()` is the recipe's helper that returns the largest aspect-preserving size within the model's image limits.